**Not allowed, Linked personal accounts, and Allowed on the Claude Git providers page**

**Not allowed** and **Linked personal accounts** are expandable groups on the Git providers page (Claude Team and Enterprise plans) that show GitHub accounts that aren't allowed: organizations in the first, personal accounts in the second. An Owner selects linked accounts there and clicks **Unlink** to remove them or **Allow** to keep them. Under **Allowed**, **Disallow** takes an account off the allowed list and preserves its link. Unlinking an allowed account removes it from the allowed list too.